It is the start of the day, the overnight production file never arrived, and an operations director is about to set priorities from the morning report. The Claude for Manufacturing plugin's shared guidance, "Absent is not zero, and stale is not current," tells its skills what to do here. If last night's export did not land, the skill says so at the top of the output. One thing alone may go above that notice: a safety implication. The skill is also told never to silently reuse yesterday's file in place of the one that is missing. Anthropic's file gives the reason directly: a production report built on stale data is worse than no production report, "because it gets believed and acted on." The director therefore reads about the missing file before reading any production number.